A saving of 8-10 hours per teacher per week, across multiple classes, is one of the key results Anthropic reported for a UK-focused education platform built on Claude. The same customer story reported a 60-70% reduction in the time spent marking digital quizzes and assessments. Both numbers belong to Dolly, whose platform uses Claude in Amazon Bedrock to grade assignments for teachers.